**OAuth and Workload Identity Federation for individual holders**

Without API keys, an individual in Anthropic's Cyber Verification Program still has ways to authenticate. OAuth handles Claude Code, Claude Console, and claude.ai, while workloads that need programmatic access must rely on Workload Identity Federation where such access is offered. The deadline for giving up static or long-lived credentials for model access is December 15, 2026. This arrangement is the Credential Management rule of Defense Access for Individuals.